Devon maintains a shared dotfiles repository for his team. A colleague reports that after updating Claude Code, pressing Backspace no longer clears a selected artifact link from the bottom of the screen. Devon tries assigning a new key in `~/.claude/keybindings.json`, and nothing changes.

The action involved is `footer:dismiss` in the `Footer` keybinding context, which covers navigation of footer indicators such as tasks, teams, diff and artifacts. Before v2.1.281, Backspace and Delete were bound to it and dismissed the selected artifact link from the footer. The action is now unbound, and binding a key to it has no effect, so no edit by Devon will bring that behavior back through this action.

He has nothing urgent to clean up. A `keybindings.json` that names `footer:dismiss` remains valid, so the line can stay in the team's file.